Adaptive thinking beats `between_tools`, the setting without up-front thinking, in two Claude Sonnet 5.5 situations. One is changing effort from turn to turn: with `between_tools`, a per-message `output_config.effort` (a beta feature) that differs from the level in effect returns a 400 error. The other is a reasoning task in a request without tools, where `between_tools` makes the model answer with no thinking first and accuracy is lower.